A backend developer at a publishing house inherits an integration from a colleague who has moved teams. He wants to know which webhook endpoints the organization already has, look closely at one, drop a stale one and register a replacement.

All four jobs are covered by the organization webhook endpoint calls in the Claude API's beta Organization endpoints. The collection path handles listing and creating:

```
GET  /v1/organizations/webhooks
POST /v1/organizations/webhooks
```

`GET` lists the organization's webhook endpoints, and `POST` creates a new one. Work on a single endpoint uses its ID in the path:

```
GET    /v1/organizations/webhooks/{webhook_endpoint_id}
DELETE /v1/organizations/webhooks/{webhook_endpoint_id}
```

He lists everything, retrieves the doubtful one by its `webhook_endpoint_id` with `GET`, removes it with `DELETE`, and then creates the replacement with `POST /v1/organizations/webhooks`.